**Q: Our audit logic marks a request as signed off when a `user.custom_tool_result` arrives for the approval tool. Good enough?**

No. In Claude Managed Agents with async tools (beta), the agent calls tools from scripts, and a script can send a custom tool's result itself. The result arriving doesn't show that a person approved anything.

In any environment, the script needs a call that can use a credential the API accepts for `user.custom_tool_result`. A self-hosted sandbox adds another path: any code that can use the worker's credential can send the result too.

Base sign-off on approval records that you fill from the approver. Then guard the risky step directly, by setting `always_ask` on the tool that performs it or by checking the approval in your code that performs it.